Overnight, a hospital staffing agency's internal directory app began failing on one of the units it tracks in Claude, while a second failure said nothing more than `Role not found.` The developer suspected a broken key.

Both responses are how the Claude Compliance API's organization, role and group endpoints report an ID they cannot read. They return a 404 with type `not_found_error` when the path ID (`org_uuid`, `role_id` or `group_id`) does not exist or no longer belongs to a tree the calling key can read. Roles and groups can be deleted, and an organization can be unlinked from the parent tree.

Only the organization message repeats the ID:

```text
The "ce86b5f3-7c16-48b3-a9f3-e1d2c4b8a0f1" organization does not exist or the requester is not authorized to access it.
```

The role and group messages (`Role not found.`, `Group not found.`) are generic, so the app should log the ID it sent.